An astronomy app wants one-line captions for constellations and long explainers for planets, all produced in a single background job. Its developer is hunting for a job-wide place to set the model and the output length, and worries that both kinds of text must share one limit.

In Claude Platform's Message Batches API, these settings belong to each request. Every entry in `requests` has a `custom_id` and, next to it, its own `params` object holding the Messages API parameters `model`, `max_tokens` and `messages`. In TypeScript:

```typescript
const messageBatch = await client.messages.batches.create({
  requests: [
    {
      custom_id: "caption-orion",
      params: {
        model: "claude-opus-5-6",
        max_tokens: 200,
        messages: [{ role: "user", content: "Write a one-line caption for Orion" }],
      },
    },
    {
      custom_id: "explainer-saturn",
      params: {
        model: "claude-opus-5-6",
        max_tokens: 16000,
        messages: [{ role: "user", content: "Explain Saturn's rings" }],
      },
    },
  ],
});
```

The caption and the explainer get different limits within one batch. A batch request can't set `max_tokens: 0`.